A freelance developer bills a bakery chain for an ordering agent and wants to show his client what a session has cost so far. On one session, the cost figure simply isn't there.

He is looking at `list_cost` in `BetaManagedAgentsSessionUsage`, the usage object of the Claude Managed Agents beta Sessions API. The field gives the cumulative list cost of the session across all turns, priced at public list rates. It is optional and holds either a `BetaMonetaryAmount` or null.

Its absence has a documented cause: `list_cost` is absent until cost tracking is available for the session. His code therefore treats a missing or null `list_cost` as "no figure available" instead of a cost of zero, and the client report labels the amount as priced at public list rates.